**Q: My old sessions from other projects don't show up in Claude Code's `/resume` list. Am I right that it's filtering by folder?**

You are right. Since Claude Code 2.1.108, the `/resume` picker defaults to sessions from the current directory. Press `Ctrl+A` in the picker to show sessions from all projects.

Version 2.1.108 also made three improvements to error messages. Server rate limits are now distinguished from plan usage limits, so you can tell which kind you hit. Errors with a 5xx or 529 status show a link to status.claude.com. An unknown slash command now produces a suggestion of the closest matching command.